Staff at a river conservation group keep asking Helen to hook Claude up to everything: email, shared files, the donor database. Her signed AI use policy approves only Google Drive and Gmail for now, with Salesforce listed as not yet.

These links between Claude and other systems are connectors, and an Owner manages them under Organization settings > Connectors. Anthropic's recommendation for nonprofits is to decide a day-one list and add only those, so Helen adds Google Drive and Gmail and leaves Salesforce off.

Approval doesn't have to be all or nothing. On both Claude Team and Enterprise plans, she can also restrict what each connector may do, organization-wide. One caution applies on Team: any connector she adds is available to all staff.